Scoring begins, scoring continues, scoring finishes: a single pass by the grader in Claude Managed Agents (beta) shows up in that order. The grader is a separate process with an independent context window, and it checks the agent's artifact against the rubric of an outcome (a stated definition of "done"). A developer reading a session's events in sequence first sees the beginning of scoring as `span.outcome_evaluation_start`. The heartbeat in the middle is `span.outcome_evaluation_ongoing`, and the completion of that iteration's scoring is `span.outcome_evaluation_end`.